At a university press on Claude Enterprise, editors keep asking each other, "Who do I talk to here when Claude gives me trouble?" Hannah, an Owner of the organization, wants to point them to the press's own systems coordinator, and she wonders whether the setting that governs support contacts will do that.

It serves a different purpose. Support contacts control who in the organization can reach Anthropic's human support team. To tell members whom inside their own organization to contact for help with Claude, Hannah should use the internal help contact setting, which is separate. She would name the systems coordinator there. If she also wants the coordinator to be able to open tickets with people at Anthropic, that second goal belongs to the Support contacts setting on the Enterprise plan.